# Questions and answers on the memory-management skill's lookup flow

**What is the memory-management skill?**
It is a part of the productivity plugin in Anthropic's GitHub repository anthropics/knowledge-work-plugins, stored at `productivity/skills/memory-management/SKILL.md`. It sets out a memory system in two tiers that decodes shorthand, acronyms, nicknames and internal language, with the aim that Claude understands requests as a colleague would.

**How is it marked for invocation?**
The frontmatter at the top of its SKILL.md file carries the setting `user-invocable: false`.

**Where does it tell Claude to look first for an unfamiliar term?**
The first stop is `CLAUDE.md`, the working-memory file that the skill calls the hot cache. In the skill's invented example, "ask todd about the PSR for phoenix", all three terms are found there: Todd Martinez of Finance, the Pipeline Status Report, and a database migration project.

**What happens when the hot cache has no entry?**
The second step is a search of `memory/glossary.md`, the full glossary in the `memory/` directory.

**What if the glossary has no entry either?**
The final step is to ask the user. The skill's wording for the question is "What does X mean? I'll remember it."

**Why use tiers?**
By the skill's account, the tiered approach keeps `CLAUDE.md` lean, at about 100 lines, while supporting unlimited scale in `memory/`. Its format guidance for `CLAUDE.md` recommends tables for compactness and a total of about 50–80 lines.